Only the weekly digest in a neighborhood newsletter app needs a stopwatch. The developer's workaround was to build a second client just for that Claude call, repeating the logging setup.

The Anthropic Python SDK has a shorter route. Middleware is code that runs around each request, and `with_middleware()` adds some for one call. Here `logging_middleware` and `timing_middleware` are the developer's own functions:

```python
client = Anthropic(middleware=[logging_middleware])

digest = client.with_middleware(timing_middleware).messages.create(
    model="claude-opus-5-6",
    max_tokens=1024,
    messages=[{"role": "user", "content": "Write this week's digest intro."}],
)
```

This request runs both logging and timing. `client` itself does not change, so other requests made with it run logging alone. The method works by returning a copy of the client, and that copy shares the original's HTTP client. For that reason, do not close the copy.